**Running an organization's mod after users' mods in Claude Code**

Sometimes an organization's mod, a plugin that executes code in Claude Code, should act on what remains once users' own mods have handled an event. In that spot the mod never sees an event that a user's mod didn't forward, and a forwarded event arrives as the users' mods left it, which may differ from the original request. An administrator chooses this late position by adding the mod's id to the `appendPlugins` list in managed settings.